**`hold_on_cache_impact` on `reload_plugins`**

`hold_on_cache_impact` was added to the `reload_plugins` control request in version 0.3.268 of the TypeScript Claude Agent SDK. It holds a plugin reload when that reload would invalidate the session's prompt cache. In TypeScript the option is written in camelCase and passed to the `reloadPlugins` method of `Query`:

```ts
Query.reloadPlugins({ holdOnCacheImpact: true })
```